# Questions and Answers on Permissions and the Sandbox in Claude Code 2.1.251

**Who approves browser actions taken through Claude in Chrome?**
From version 2.1.251, browser actions always pass through Claude Code's permission checks. Sessions with telemetry disabled are included. Those sessions had relied on the Chrome extension's own prompts until this release.

**Can a sandboxed command tamper with the file that holds its output?**
The release changed how Bash command output files are created and read back when commands run in the sandbox. The stated purpose is that a sandboxed command cannot redirect those files or replace them.

**Do server-managed settings take effect without the user's approval?**
Some do not. Approval is required first for server-managed settings that weaken sandbox isolation, inject credentials, terminate sandbox TLS, or send sandbox traffic through your own proxy.

**Does the approval dialog repeat every managed setting each time?**
It does not. Version 2.1.251 improved the managed settings approval dialog so that it shows only what has changed since the last approval.

**Could pressing Enter to send a prompt accept an offer by accident?**
The release addressed this for two kinds of offer: suggestions to install a plugin or LSP, and the offer to make auto mode the default. Both wait until you have sent or cleared the text that you are typing. As a result, the Enter keystroke that submits a prompt cannot also serve as the answer to one of them.